A firewall that admits only some of Anthropic's outbound IP addresses can let one Claude Code connection test through to a GitHub Enterprise Server instance and block another, since the two tests don't necessarily come from the same addresses. For a firewalled instance, the remedy is to allow the complete set. The message that points to this fix reads:

```text
Connection test passed, but a second test failed.
```

That second test mirrors how Anthropic-hosted cloud sessions connect. GitHub Enterprise Server support covers Team and Enterprise plans.